`clear_thinking_20251015`, the thinking block clearing strategy of Claude API context editing (beta header `context-management-2025-06-27`), has a required position when it shares a request with another strategy. It must be the first item in the `edits` array of `context_management`. Tool result clearing, `clear_tool_uses_20250919`, comes after it. The smallest Python argument that respects this rule is:

```python
context_management={
    "edits": [
        {"type": "clear_thinking_20251015"},
        {"type": "clear_tool_uses_20250919"},
    ]
}
```